**Q: I blocked a remote MCP server in the Enterprise Admin Console a minute ago, and a developer says it's still responding in Claude Code. Does the block skip servers that people add themselves?**

No, it covers them. **Blocked plugin MCP servers**, on the **Connectors** page under **Organization settings > Desktop 3P**, stops Claude Code in the terminal from connecting to remote MCP servers whose URL matches an entry. Despite the word "plugin" in its name, that includes servers developers add themselves.

What you're seeing is probably timing. If the developer added the server and it was already running when you blocked it, the server keeps answering in that session. Also confirm that the server's URL matches your entry, because the block works by URL.